For a missing Xero connector, the month-end-prep skill in Anthropic's Small Business plugin asks for two exports: the Profit and Loss report, and the Account Transactions report with all accounts selected. It also asks for the unreconciled line count from the bank reconciliation screen, since no export carries that number. For a missing NetSuite or MYOB connector, it requests the month's P&L and transaction detail as two exports. MYOB holds no bank balances, so the bank side of the close comes from a statement.